**A checklist for the adaptive thinking migration ticket**

*I'm writing the ticket for moving our Claude API calls off manual budgets. What are the actual steps?*

Three changes move a request from extended thinking (a budget you set) to adaptive thinking (Claude decides how much to reason):

1. Set `thinking` to `{type: "adaptive"}` and remove `budget_tokens`. On models where thinking is always on or on by default, leaving out `thinking` also works.
2. Control depth with `output_config.effort`. Begin from Anthropic's recommended effort levels and compare them on your evaluations instead of converting the old budget.
3. Size `max_tokens` to hold both the thinking and the response text.

Add a precondition to the ticket: Claude 4.5 and earlier models support only extended thinking, so those calls need a more recent model first.